**Compiler settings for a TypeScript MCP server**

*Q: I've written plenty of TypeScript and would rather not guess at the config. Which compiler options does the MCP server quickstart use?*

The Model Context Protocol (MCP) weather server quickstart for TypeScript places this `tsconfig.json` in the project root:

```json
{
  "compilerOptions": {
    "target": "ES2022",
    "module": "Node16",
    "moduleResolution": "Node16",
    "types": ["node"],
    "outDir": "./build",
    "rootDir": "./src",
    "strict": true,
    "esModuleInterop": true,
    "skipLibCheck": true,
    "forceConsistentCasingInFileNames": true
  },
  "include": ["src/**/*"],
  "exclude": ["node_modules"]
}
```

Sources live under `./src` and compiled output goes to `./build`. The target is ES2022, and both `module` and `moduleResolution` are `Node16`, even though the quickstart itself requires Node.js 24 or higher. Four flags are switched on: `strict`, `esModuleInterop`, `skipLibCheck` and `forceConsistentCasingInFileNames`. Everything matching `src/**/*` is included and `node_modules` is excluded.